"The tidy prompt is more expensive, so revert it," reads a comment on a pull request for a Claude-powered warehouse-scheduling agent. The evidence is one eval run of the old prompt and one of the new.

A cost difference between prompt variants only means something when read against the incumbent's spread, which is the range of costs that the current configuration produces across identical runs. In one measured cleanup on a Claude agent, the cleaned configurations fell inside the incumbent's own identical-config cost spread, measured later, so "it cost more" was within noise. The solid finding was different: both configurations missed their pre-registered 80% cost intervals entirely, landing above the ceilings. The team should repeat the current configuration unchanged to measure its spread, and should judge the cleaned prompt against a cost prediction written down before the run.